The artifact `com.anthropic/anthropic-java` on Maven Central is the listing to check for the current version of the Anthropic Java SDK. The build files in the Claude API quickstart each state a fixed number instead: the Gradle file `build.gradle.kts` and the Maven file `pom.xml` both pin version 3.27.0.

```kotlin
dependencies {
    implementation("com.anthropic:anthropic-java:3.27.0")
}
```

```xml
<dependency>
  <groupId>com.anthropic</groupId>
  <artifactId>anthropic-java</artifactId>
  <version>3.27.0</version>
</dependency>
```